Wei, a freelance web developer, had just finished a session with Claude that went unusually well. He had two practical questions about saving what had been learned: when should he do it, and which file would the new notes go into?

The `/revise-claude-md` command in the CLAUDE.md Management plugin answers both. On timing, it is meant to be run after a productive session to capture new insights, so Wei should run it now that the work is done:

```
/revise-claude-md
```

On placement, the command suggests updates to the appropriate `CLAUDE.md` or `.claude.local.md` file. CLAUDE.md files serve as project memory, giving Claude the context it needs in a codebase. The suggestions reach Wei as diffs, and the plugin applies them only if he approves.